# Decision Guide: Tool Access in Claude Code Action

Claude Code Action, from the GitHub repository anthropics/claude-code-action, runs Claude on GitHub issues and pull requests (PRs). These questions help settle how much Claude may do in a given repository.

**Must your allow rules be the complete list of permitted tool calls?**

The documentation has a list titled "What Claude Cannot Do" and says that the action gives Claude no tools for those operations. It adds a qualification about auto mode, which is the default. In auto mode, a tool call outside your allow rules can still run if the safety review passes it. If that is acceptable, keep the default. If you want a strict list, use this setting:

```
--permission-mode acceptEdits
```

**Will Claude run Bash commands?**

No Bash command runs unchecked. A command has two routes to execution: an allow rule covers it, or the safety review passes it. A command with neither does not run.

**Should Claude see CI results?**

Claude can access GitHub Actions workflow runs, job logs and test results on the PR where it is tagged. That access depends on configuring this permission:

```
actions: read
```

**Does the task reach beyond the current repository?**

Claude has access only to the repository and the PR or issue context in which it was triggered. Executing commands outside that context is among the things the documentation says Claude cannot do, so a request should fit within the place where the action was invoked.